Whether CI is blocking a pull request is decided by its required checks, not by advisory bot failures. A failing advisory bot is not a blocker, and it appears on the status page only when it calls for an action. The gating state is read with this command:

```bash
gh pr checks <n> --repo <repo> --required
```

This is the CI rule that the project-artifact skill in anthropics/claude-plugins-official gives Claude for software projects tracked by PR.